One cause of a 400 error in the beta Claude Managed Agents API for Amazon Bedrock is a reference to a web tool that Bedrock does not support. The request fails even when the reference only switches the tool off with `enabled: false`. The trigger is any entry in the `configs` of an `agent_toolset_20260401` tool (the agent toolset) that names `web_fetch` or `web_search`.